A finance director has thirty minutes booked with a lawyer about a bank authorization that the board will approve on paper, and she doesn't know what to bring. She has been drafting with the `/written-consent` skill from the corporate-legal plugin in Anthropic's claude-for-legal repository, with her Role set to Non-lawyer.

When such a user says no attorney has reviewed the consent yet, the skill's Step 4.5 gate provides a five-part brief to take to one:

1. What the action is (the resolution).
2. What the analysis found: state-law notice, signature threshold and any flagged conflicts.
3. Open questions, meaning anything flagged for attorney verification.
4. What could go wrong.
5. What to ask the attorney.

The skill offers this brief because executing a written consent binds the entity and becomes a corporate record. The final signatory-ready draft is held back until she explicitly confirms attorney review.